A circuit breaker reset in Inference hooks (Claude Enterprise only) restores enforcement after sustained AI security server failures stopped it. It happens automatically when one of Anthropic's recovery checks receives a valid verdict, and deny qualifies as much as allow. If the check ends in a webhook failure, the breaker stays tripped and checking goes on. Owners have a manual route, since **Enforce verdicts** can be switched back on whenever they choose. Note that configuration changes made by an Owner end the automatic checks.